**Filesystem configuration for agents: four mount strategies**

Filesystem controls decide which files a Claude Code or Agent SDK agent can read and write. The choice turns on two questions: does the agent need to write at all, and should what it writes persist?

When the task is analysis only, the code is mounted read-only:

```bash
docker run -v /path/to/code:/workspace:ro agent-image
```

Such a mount blocks modification but not reading, so credentials inside the directory remain exposed. Sensitive files should be excluded or sanitized beforehand, and it is worth considering copying just the needed source files or using `.dockerignore`-style filtering.

An agent that needs a throwaway workspace in a container is given `tmpfs` mounts. A `tmpfs` mount exists only in memory and is cleared when the container stops:

```bash
docker run \
  --read-only \
  --tmpfs /tmp:rw,noexec,nosuid,size=100m \
  --tmpfs /workspace:rw,noexec,size=500m \
  agent-image
```

A third case arises when someone wants to look over the agent's changes before they are kept. An overlay filesystem serves this purpose. The agent writes freely, the underlying files stay unmodified, and the changes collect in a separate layer that can be inspected, applied or discarded.

Output that must persist fully goes to a dedicated volume, which should be kept separate from sensitive directories.

| Need | Strategy |
| - | - |
| Analyze without modifying | Read-only mount |
| Ephemeral writes | `tmpfs` |
| Review before persisting | Overlay filesystem |
| Fully persistent output | Dedicated volume |